**Q: A teammate wants to add every partner we work with as a "trusted organization" for our Managed Agents sandboxes so nothing breaks. Sounds harmless?**

It carries real risk. In Claude Managed Agents (beta), trusting an organization makes its API keys and access tokens work in your sandboxes the same way credentials from the session's organization (the one running the session) do. That also gives malicious sandbox code a destination: it can send your data to a trusted organization. Add only organizations that you would trust with everything in your sandboxes.

Treat trust as the fallback for a Claude API call that can't be moved out. It also doesn't cover everything: calls that fail with a key from any organization, and calls triggering another organization's Claude Code routine, must still move.